Volunteers at an animal shelter see "Complete" on the screen while the adoption-profile agent has written only half the profiles. The Ruby app marked the job finished at the first idle status, just as the agent was waiting for permission to use a tool.

In Claude Managed Agents, idle events carry a stop reason. When `stop_reason.type` is `:requires_action`, the session is waiting on the client and the work is unfinished, so the loop over `client.beta.sessions.events.stream_events(session.id)` must continue.

```ruby
in :"session.status_idle"
  break unless event.stop_reason.type == :requires_action
```

The replies are not sent from this branch. Each call is answered at its own event: an `agent.tool_use` or `agent.mcp_tool_use` event with `evaluated_permission == :ask` gets a `user.tool_confirmation` carrying that event's `id`. Use `"deny"` when the run is unattended, and do not allow everything by default.